A travel itinerary service calls Claude Opus 5.5 through two platforms, and its configuration file holds two different name strings. The Claude API entry is `claude-opus-5-5`, while the Amazon Bedrock entry is `anthropic.claude-opus-5-5`. A new backend developer is unsure how these names work and whether a given name always refers to one fixed version. Her workaround has been to leave the file untouched.

The place to settle this is the Claude Platform page "Model IDs and versioning", at https://platform.claude.com/docs/en/about-claude/models/model-ids-and-versions. It explains how Claude model IDs, aliases, and pinned snapshots work, which are the three concepts behind her question about naming and versions.

A model ID is the string that identifies a model on a platform. Both strings in her file are valid IDs for Claude Opus 5.5. Amazon Bedrock's bedrock-runtime uses a third form, `global.anthropic.claude-opus-5-5`.